**What does the Zoom plugin for Claude have to say about cobrowsing features?**

The partner-built Zoom plugin, kept in Anthropic's knowledge-work-plugins GitHub repository, is a Claude plugin for planning, building and debugging Zoom integrations. Among its skills is one named cobrowse-sdk, and that skill carries a features reference for the Zoom Cobrowse SDK. Four topics appear in it: annotations, which let agents draw on the shared screen; privacy masking, which hides sensitive information from agents; Bring Your Own PIN (BYOP), which replaces Zoom-generated PINs with your own; and session control, meaning ending, pausing, resuming and listening for events. The reference describes the SDK's features as serving privacy, collaboration and customization.